"Turn off the MCP connector" is an action that an organization admin takes in the Claude Console. The MCP connector is the part of Claude Managed Agents (beta) that links agents to Model Context Protocol (MCP) servers for external tools, data sources and services. The setting is organization-level, and its effects fall on Managed Agents sessions whose agents use MCP servers. Amazon Bedrock is the exception: Managed Agents is in beta there too, but this Console setting is not available on that platform.